Leave the winner of a hillclimb eval unnamed and array position settles the matter. With versions listed as `baseline`, `v1`, `v2`, `v3`, the report takes `v3` as the best one because it comes last, and `baseline` as the baseline because it comes first. The list in question is `variants` in the hillclimb/v2 `state.json`, the handoff file between adapter and renderer. The field whose absence triggers the last-entry assumption is `summary.best_variant`, which holds a variant id.